`navigate`, `screenshot` and `left_click` are the three members, or browser actions, implemented by `MyBrowser`, the driver in Anthropic's advanced example for the beta browser toolset (Python and TypeScript SDKs). The class also implements `_browser_state` (TypeScript: `browserState`), the state report that every driver needs. Two parts of the example aren't ready-made. `backend` is a placeholder for your own wrapper around a browser automation library such as Playwright, and the URL policy shown with the driver is only an example.